**Why does a colleague say 100 images per Claude API call when I was told 600? One of us is wrong.**

Both numbers are real, and the model's context window decides which one applies. A model with a 200k-token context window accepts at most 100 images in one API request. Every other model accepts at most 600. So look up the context window of the model that each of you calls.

A third figure also circulates: the claude.ai app takes 20 images per message, with each file limited to 10 MB. That cap belongs to the app.

Treat 600 as an upper bound. The request size limit can stop you sooner, and any API request with more than 20 images faces a stricter per-image dimension limit.